**Q: I was planning to cut every document into equal pieces for my Claude RAG pipeline on Bedrock. Is that too naive?**

It is a legitimate method called size-based chunking: you divide a document into chunks of roughly equal character or word count. For RAG (Retrieval Augmented Generation), it is the most straightforward approach, easy to implement and reliable across different document types.

Know its downsides before you commit. Words get cut off mid-sentence, chunks lose important context from the surrounding text, and related content can be split across multiple chunks. The Claude Academy course "Claude with Amazon Bedrock" illustrates this with a 325-character document divided into 3 chunks of about 108 characters each: one chunk ends with "signific" and the next begins with "ant strides". Adding overlap between neighboring chunks addresses the lost context.